**We built an internal alerts channel for Claude Code. Are we stuck with Anthropic's approved plugins, or can we approve our own?**

You can approve your own. By default, any plugin on the Anthropic-maintained allowlist may register as a channel, an MCP server that pushes events into a running session (research preview). Team, Enterprise, and Console admins can set `allowedChannelPlugins` in managed settings to substitute their own list. That lets you narrow which official plugins are allowed, approve channels from your internal marketplace, or do both.

Two cautions apply. Your list replaces Anthropic's rather than extending it, so include any official plugins you still want. The setting also requires `channelsEnabled: true`.